**Q: What does the product-legal plugin in claude-for-legal actually cover?**

The Product Counsel Plugin, which lives under `product-legal` in Anthropic's claude-for-legal GitHub repository, handles four product legal workflows: launch review, marketing claims review, feature risk assessment, and fast "is this a problem?" triage. All four rest on a risk calibration that the plugin learns from a company's own launch review history. Its judgments are therefore meant to reflect what blocks a launch at that particular company, rather than what might block a launch at a generic one.